Avoiding the 10 percent endpoint premium on Claude Models on Google Cloud (Google managed) means picking the one endpoint type that the premium is measured against: the global endpoint. For models from Claude Sonnet 4.5, Claude Haiku 4.5, and Claude Opus 4.5 onward, the platform also has an option that confines dynamic routing to a geographic area, named the multi-region endpoint, and it carries the premium. Regional endpoints carry the same 10 percent, and they are offered for Claude Sonnet 4.6 and earlier models.